**Q: What comes back from `POST /v1/user_profiles`? Writing a parser.**

The Claude API returns a `UserProfile` object, the record of the end customer you registered. Its `type` is always `user_profile`. Its `id` is the profile's unique identifier and starts with the prefix `uprof_`. Its `created_at` is an RFC 3339 timestamp of when the profile was created. An excerpt showing only those three fields, with the ID shortened:

```json
{
  "type": "user_profile",
  "id": "uprof_...",
  "created_at": "2026-09-15T09:12:44Z"
}
```

Save the `id`, because Messages, Message Batches and token counting requests send it in the `anthropic-user-profile-id` header to attribute a request to that customer.